A brand manager at a retailer has found a cloned login page imitating her company's site. She has read about an AI investigator that traces the network behind such fakes and wants to know whether it is a working product or only a demonstration.

That investigator is Outtake's Recon Agent, built on Claude using Claude Code and the Claude Agent SDK. As of Anthropic's article of July 22, 2026, the Recon Agent was live and running investigations.

The agent goes beyond taking down a single cloned page. It gathers and classifies evidence from the impersonation, follows leads to connected infrastructure, and maps the adversarial network in a graph. Its final step is a report explaining the investigation process, with a profile of the threat actor and a reconstructed timeline of what the attacker did. Sessions ran a median of 16 minutes, and the longest had lasted two hours.